The Gem MCP for Claude, the tool set behind the Gem plugin in the Claude marketplace, lists 24 tools for working with Gem recruiting data. By their names, the tools cover people, applications, jobs, openings, tasks, projects, sequences, metrics, saved reports, dashboards and widgets. Examples include `get_person`, `get_application`, `save_project`, `edit_sequence_stages`, `query_metrics` and `delete_widget`.